**How logging in to a Claude account works**

Claude presents the same two login options on the web at claude.ai, in the desktop app and in the mobile apps: "Continue with Google" and "Continue with email." A dedicated Claude password is not one of the choices, because creating a password for a Claude account isn't possible at this time.

The Google route relies on the credentials of a Google account. Clicking "Continue with Google" brings up a modal in which the person types their Google email address and password. Once they click "Next," they are authenticated into their Claude account. The password entered here belongs to Google and is not a Claude password.

The email route relies on a link. The person types their address into the email field and clicks "Continue with email." Claude then sends a message whose subject line reads "Secure link to log in to Claude.ai," and the message contains the login link.

What the link does depends on where it is opened. When the device that asked for the email is also the device that opens the link, the person is redirected automatically into their logged-in Claude account. When the two devices differ, as when someone requests the email in a web browser and reads it on a phone, the email still shows a "Sign in with Claude.ai" link, but clicking it produces a verification code. That code has to be entered on the original device, the one where the login email was requested, to complete authentication.